**Q: Our workspace definitely has Claude Tag instructions, so why is the channel's instruction source an empty list?**

You probably read stored values, which is the default. In `sources`, the entry for `instructions` is a list of the levels that contribute text, and a stored read can name only the channel or workspace you asked about. A channel with no text of its own therefore shows an empty list.

Repeat the `GET` with `include_inherited` set to `true`. The list then covers every contributing level, ordered broadest first, so the workspace comes before the channel. An empty list in that read means that no level supplies any instructions. The Claude Tag API is in beta and available only to Claude Enterprise organizations.